**Q: I uploaded a plugin through Customize in Claude and figured everyone on our Team plan would get it. Nobody did. Did the upload break?**

The upload worked as designed. A plugin uploaded through your own Customize menu is installed only for you and isn't distributed to the organization.

If sharing is turned on for your organization, you can share the plugin with specific colleagues or groups. That setting is on the "Policy" tab of Organization settings > Plugins & skills. Organization-wide distribution goes through a plugin marketplace, which Owners and Primary Owners manage on Team and Enterprise plans. On Enterprise plans, members with a custom role that includes managing the organization's libraries can manage it too.